**Beta shapes versus GA shapes for Files and Skills**

After 2026-08-27, a raw HTTP request carrying `files-api-2025-04-14` or `skills-2025-10-02` still got the beta response shapes for Files and Skills. The Anthropic Python SDK itself dropped both dated headers in version 1.2.0, so its beta calls started returning the generally available (GA) shapes used by `client.files` and `client.skills`. Their type names carry a `Beta` prefix and live under `anthropic.types.beta`. The namespaces that changed were `client.beta.files` and `client.beta.skills`.

```python
client.beta.files.list()   # same shape as client.files, no dated header
client.beta.skills.list()  # same shape as client.skills, no dated header
```